Claude Models on Google Cloud (Anthropic managed) gained API tracing on December 15, 2026. Setup has two parts. You need the `roles/claude.admin` role, and you add an OpenTelemetry destination, the place where spans are sent. The destination can be added in the Claude Console or with the Admin API. Once it exists, the API exports spans for your requests to it.